**`stop_reason: "refusal"` in a stream you stop reading**

`stop_reason: "refusal"` counts for the SDK thread helper even when the application doesn't read the stream to its end. On Claude's message threads (beta), if reading stops after the stream has shown that stop reason, the helper handles the turn as a refusal. It doesn't keep the turn in the conversation, and the following turn opens a new thread with a create request.